**The SonarQube plugin: purpose and approach**

SonarQube is a plugin in the Claude plugin marketplace, made by SonarSource. Its stated purpose is to enforce SonarQube code quality and security automatically in the agent coding loop, the cycle in which an AI agent reads, writes and revises code.

SonarSource's listing describes the underlying method as multi-layered analysis. The foundation is deterministic verification, meaning checks that return the same result for the same input, and AI-powered capabilities complement it. According to the listing, this combination is what allows Sonar to enforce organizational standards consistently, repeatedly and automatically.

The plugin extends those standards to code that an agent writes. SonarSource says that every line of code Claude produces is held to the same quality standards that already govern developer-written code. It names four elements of those standards: 7,500+ rules, secrets scanning, agentic analysis and quality gates, applied across 40+ languages. A quality gate is a set of conditions that code must meet in order to pass.

The plugin's coverage spans five kinds of finding, again across 40+ languages:

- code smells, which are patterns that make code harder to maintain
- duplication
- complexity
- SAST, or static application security testing
- secrets detection

The first three concern the quality of the code, and the last two concern its security, which corresponds to the two goals, quality and security, named in the plugin's purpose.